**Supported model IDs for structured outputs**

The structured outputs feature of Claude Platform, in which a response follows a JSON schema sent with the request, is supported on twenty model IDs:

`claude-fable-5-2`, `claude-mythos-5-2`, `claude-fable-5-1`, `claude-mythos-5-1`, `claude-fable-5`, `claude-mythos-5`, `claude-mythos-preview`, `claude-opus-5-6`, `claude-opus-5-5`, `claude-opus-5`, `claude-sonnet-5-6`, `claude-sonnet-5-5`, `claude-sonnet-5`, `claude-haiku-5-5`, `claude-haiku-4-5-20251001`, `claude-opus-4-8`, `claude-opus-4-7`, `claude-opus-4-6`, `claude-sonnet-4-6` and `claude-opus-4-5-20251101`.

Two of these IDs end in a date: `claude-haiku-4-5-20251001` and `claude-opus-4-5-20251101`. The feature's status is stable.